**To a colleague preparing a first Claude API baseline**

You asked how to estimate cost per task for the support assistant now that a paid baseline run has been declined. An estimate from the code is acceptable as long as you label it an estimate. Here is the order I would follow.

Start with sizes. The Claude API's `count_tokens` tells you how many tokens a prompt or file contains, and it does so without running inference. Use it on the system prompt and on the reference files that the assistant sends.

Next come prices. Fetch Anthropic's Pricing page and take the per-model rates and multipliers from it. Regular input, cache writes, cache reads and output are each billed at their own rate, and the cache read fraction differs by model. Please do not type in a price because you recall it from an earlier project. Memory is not a source for any model's rate, in a report or in code. Write down when you fetched the page and cite it beside each figure.

Finally, test the result against reality. If anyone knows the monthly bill or can read it off the Console, scale your estimate to a month and compare the two. A gap usually has one cause: the estimate priced a single turn, while real conversations carry a history that grows over many turns. Should your number diverge from the bill, look at that history growth first.

Keep the interactive assistant separate from the nightly job throughout, since cost per task means nothing when blended across different traffic classes.